# Before and after: time limits changed in Claude Code 2.1.260

Version 2.1.260 of Claude Code, Anthropic's agentic coding tool, adjusted four time-related behaviors that affect long-running work.

| Area | Before 2.1.260 | From 2.1.260 |
|---|---|---|
| `/ultrareview` and `claude ultrareview` waiting on a long-running cloud review | 30 minutes | Up to 45 minutes |
| Background commands started by subagents | One-hour limit | Run until they exit or are stopped |
| Recovery compaction on very large contexts | Timed out at 10 minutes | No longer times out at 10 minutes |
| Self-hosted runner's `--kill-session-after-min`, for a session only waiting on its user | Session killed, failure reported | Session released |

**Cloud reviews.** The longer wait applies to both entry points, the slash command and the `claude ultrareview` subcommand.

**Subagent commands.** Removing the one-hour cap made subagents match the main session.

**Compaction.** The recovery fix was part of an improvement to auto-compact, the automatic compaction of a session's context, for 1M-context models. Under the same improvement, Opus and Fable sessions compact shortly before they reach the 1M-token limit.

**Self-hosted runner.** A released session is paused and can be resumed on the next message. The new treatment covers the case in which the session is doing nothing except waiting for its user; earlier versions killed such a session and reported it as a failure.